Anthropic's data use terms, published at https://www.anthropic.com/legal, apply to customers who use Claude through Microsoft Foundry. In that arrangement Anthropic acts as an independent processor for Microsoft and provides its safety and data commitments. Accessing Claude by way of Azure does not remove those terms. Customers with data retention or HIPAA requirements should consult the data handling rules for Claude in Microsoft Foundry first and send data only afterward.